**Keeping a branch alive under strict tsc**

To get an apparently dead flatten branch through strict TypeScript checking, the rulebook-guided port of toml 0.10.2's encoder (Translation A) declared its variable as `t: Array<string|number|(string|number)[]>`. The branch sits in `TomlArraySeparatorEncoder.dump_list` and handles subclasses that override `dump_value` to return an array, a case the difference report says had been foreseen precisely. The instruction came from the migration's inventory, whose row for `encoder.py:260` explicitly prohibited removing the branch. This took place in run1-toml, the first dogfood run of Anthropic's code-migration-kit-with-claude-code.